`ZOOM_ROLE` sets the signature role for a Zoom Meeting SDK integration in Unreal, and it is required. The value `0` means attendee and the value `1` means host. The partner-built Zoom plugin's Unreal environment variables reference, in the GitHub repository anthropics/knowledge-work-plugins, gives "App business logic" as its origin, so the application itself determines which of the two values applies.